Claude in Chrome keeps working in the background when the user switches to other tabs. If it is partway through a job such as scanning a Gmail inbox for promotional emails, the scan continues while the user looks at something else in the browser. The condition is that Chrome stays open, since the background work goes on only as long as the browser is open.